# Choosing among Claude's Google connectors

A connector links Claude to an outside service so that Claude can work with the data there. Google's services are covered by several connectors in the Claude apps, and the right one depends on where the information lives and what should happen to it.

| The need | What fits |
|---|---|
| Ask about meetings, attendees or availability | Google Calendar connector |
| Add, change or delete an event, or respond to an invitation | Google Calendar connector |
| Search emails and analyze them | Gmail connector |
| Search Drive files and read them | Google Drive connector |
| Edit Google Docs, Sheets and Slides live | Google Workspace connectors |

**Email or calendar?** Gmail and Google Calendar are separate connectors. "Who's attending the budget review meeting?" is a schedule question, so it belongs to Google Calendar. A request to find and analyze the messages that discussed the budget concerns email, which makes it a job for the Gmail connector.

**Reading a file or editing it?** Someone who wants Claude to locate a file in Drive and read what it says should use the Google Drive connector. Someone who wants a document, spreadsheet or slide deck edited live should look to the Google Workspace connectors, covered in the Claude support article "Use Google Workspace connectors".

**Cautions for the calendar choice.** The Google Calendar connector is available on Free, Pro, Max, Ultra, Team and Enterprise plans. On Team and Enterprise, an Owner or Primary Owner has to enable it for the organization before it shows up in a member's connector list. In some settings, such as the **Auto** permission mode, Claude can change the calendar without asking first. Organizations that use Outlook or Teams calendars should use Microsoft 365 instead.